# Change request: narrow our sandboxes from `publicInternet` to `gateway`

**System:** self-hosted Claude Managed Agents on Kubernetes, `cma-sandboxes` chart, namespace `cma`.

**Reason.** Our coding agents are about to start reading text written by outside contributors. `publicInternet` is meant only for agents that handle neither sensitive data nor untrusted content, since a prompt injection can make an agent send data to any address that its sandbox can reach. The rule is to use the narrowest `egress.mode` in which commands work. `closed`, the default, suits commands that need no network, and ours need a package host and a Git host. That points to `gateway`, which is for commands that need only certain hosts.

**Host list.** We list those two hosts and nothing else. `api.anthropic.com` stays off: the sandboxes don't need it, and code that carries its own Developer API key could send data out through it.

**Remaining risk.** Sandbox code can send data to any listed host that accepts uploads, and the Git host is one.

**Impact.** A change to or from `closed` or `gateway` makes existing sandboxes stop working. Replacing them deletes their `/workspace` files, so session owners must copy what they need first.

**Precondition.** The gateway's steps end with a `helm upgrade`, and this chart refuses an upgrade without a `release` line. Ours was copied from `cma-server-values.yaml` into `cma-values.yaml` before the original install:

```bash
helm install cma kubernetes/chart --namespace cma -f cma-values.yaml --wait
```

**For future clusters.** Settle the mode before running real sessions. On a cluster with no sandboxes installed yet, follow the gateway's steps and change `upgrade` to `install` in the last `helm` command.